**Q: Setting up the Anthropic webhook for the Linear × Claude Managed Agents bridge. I figure I should pick specific event types instead of "All events." Correct?**

Correct. The quickstart's setup guide advises subscribing only to the event types the bridge needs, which are `session.status_idled` and `session.status_terminated`, and not to "All events".

The advice follows from how Anthropic webhooks work: a workspace webhook fires for every session in the workspace, including sessions that belong to other agents, scripts or teammates, and your handler has to discard those. For production, the guide also suggests considering a dedicated Anthropic workspace, so that there are no unrelated sessions to discard.